Access Transparency's automatic triggers depend on the platform. Under Enterprise Frontier Safeguards (EFS) or Enterprise Data Controls (in beta on Claude Platform), this record of Anthropic's views of your data turns on for a workspace as follows:

| Trigger | Claude Platform | Claude Models on Google Cloud (Anthropic managed) | Claude Platform on AWS |
| --- | --- | --- | --- |
| Turn on EFS | Yes | Yes | Yes |
| Attach a customer-managed key | Yes | Yes | Yes |
| Turn off Anthropic Human Review | Yes | Yes | Not listed |